Before each renewal call, account manager Celeste digs through Salesforce for the deal's status, then searches Confluence for why the product team made a decision her customer dislikes. She wants to ask both questions in Slack.

Two categories of Claude Tag connector fit. A connector is Claude's own credential for a tool, added by an admin. Knowledge and docs tools, such as Google Drive, Notion and Confluence, give Claude answers grounded in design docs, runbooks, and prior decisions. Go-to-market tools, such as HubSpot, Gong and Salesforce, supply pipeline and customer state for account questions. Read access is the recommended level for both categories. Celeste's admin connects Confluence and Salesforce, each through a dedicated read-only account. Claude can then report where the account stands and explain the earlier decision from the pages that the Confluence account is able to read.